Compliance for a tool submitted to an Anthropic directory has two parts: all applicable laws and regulations, and Anthropic's Software Directory Policy, a standalone policy that can change over time. The promise reaches beyond the tool itself to its ordinary, intended use. A developer who submits an MCP server, Skill folder, plugin, app, or other software, container, or data represents and warrants both parts to Anthropic, as the Anthropic Software Directory Terms set out.